**Decision guide: where sensitive information may go in Claude for Manufacturing**

The Claude for Manufacturing plugin decides what a page or file may hold by looking at its audience. These cases cover the destinations that a plant meets during setup and daily use.

**If the destination is the gaps list** (the list of items still missing or unconfirmed after setup), write the rate's name and omit its number. A valid entry reads *"burden rate — not confirmed, quote-build is running on a placeholder."*

**If it is the setup summary or the config profile page,** give the rate's state, who provided it and the date, with no value.

**If it is sample data, a log or anything customer-facing,** no rate value may appear.

**If it is a file in the plugin's repository,** rates do not belong there. The plugin writes none to a repo file, and none of its skills reads one from the repo. A plant that sets its rates through environment variables and prefers a local file can keep them in `.env`, because `.gitignore` covers it.

**If it is a live dashboard,** treat it as internal. Priced downtime appears on the Operations dashboard, while customer names and customer-notification deadlines appear on the Quality Register. Sharing is left to the user: both pages are private until then, and the plugin's skills never share them.

**If the item is an NCR (nonconformance report) or an 8D problem-solving report bound for the Quality Register,** include it by reference only, and never copy in a redacted customer pack's content.

**If a run reports the Quality Register's URL,** follow it with *"Internal: it lists customer names and notification deadlines. Check who you share it with."*